# Worked example: reading a week of Claude Code token and time metrics

A team exports Claude Code metrics through OpenTelemetry and groups `claude_code.token.usage` by its `type` attribute. These illustrative totals come back:

| `type` | Tokens |
| - | - |
| `"input"` | 200,000 |
| `"output"` | 150,000 |
| `"cacheRead"` | 3,000,000 |
| `"cacheCreation"` | 400,000 |

**How many prompt-side tokens were there?** The answer is not 200,000. The `"input"` series leaves out every token read from or written to the prompt cache, and those tokens appear under `"cacheRead"` and `"cacheCreation"`. Adding the three gives 200,000 + 3,000,000 + 400,000 = 3,600,000, with nothing counted twice.

**How many cache writes had the one-hour lifetime?** The `type` attribute can't say. Five-minute and one-hour writes are both in the 400,000 under `"cacheCreation"`.

**What consumed the tokens?** The team regroups by `model`, `query_source` and `effort`, and filters on `speed` equal to `"fast"` to isolate fast mode, since other requests have no `speed` attribute. For finer attribution there are `agent.name`, `skill.name`, `plugin.name`, `marketplace.name`, `mcp_server.name` and `mcp_tool.name`. These share the cost counter's redaction, so some names can show as `"custom"` or `"third-party"`. Because the token counter and `claude_code.cost.usage` are incremented for the same requests, the two can be charted together under the same grouping.

**How much time went into the work?** `claude_code.active_time.total` also has a `type` attribute, with different values. The `"user"` series covers keyboard interaction, as when someone types a prompt in the terminal. The `"cli"` series covers processing in the main conversation, such as running tools and generating responses.